Fetching a complete list by hand from the beta Claude Tag API for Claude Enterprise organizations takes a loop: request a page, take the cursor from the response, and hand it back untouched to get the next one. The loop ends when a response carries no cursor, which the JSON shows as null. Cursors aren't meant to be parsed, modified, or constructed by client code. The cursor arrives in `next_page` and goes back out in the `page` parameter.